The scientific-problem-selection skill, from the Bio-Research plugin in Anthropic's knowledge-work-plugins repository, keeps its detailed documentation in a `references/` folder. The folder holds one file for each of the nine skills in its framework, numbered to match:

```
01-intuition-pumps.md
02-risk-assessment.md
03-optimization-function.md
04-parameter-strategy.md
05-decision-tree.md
06-adversity-planning.md
07-problem-inversion.md
08-integration-synthesis.md
09-meta-framework.md
```